Streaming is a latency lever whose value in a Claude API application hinges on the audience. Its effect is larger on the wait people feel than on the total time to finish. It is worth proposing when the code does not stream yet and a person watches the response come in, and the proposal should say plainly that felt wait is the main gain. For a caller nobody watches, it is not a lever to pursue.